**Q: I assume the Avanquest PDF API Extension can add a password to a PDF but has nothing for unlocking or signing one. True?**

That's mistaken: it has tools for both. The Avanquest PDF API Extension, an MCP (Model Context Protocol) server that brings Avanquest PDF API tools to Claude Desktop, lists `pdf_unlock` for unlocking PDFs and `sign_pdf` for signing them. Alongside those are `pdf_password_protect`, which handles password protection, and `pdf_add_watermark`, which adds a watermark. Together the four tools cover protecting, unlocking, watermarking and signing. Note the name of the signing tool: it is `sign_pdf`, with the verb first, whereas the other three start with `pdf_`.